**How to prepare a chat-only Claude Enterprise organization for the unified HIPAA configuration**

These steps are for an organization that has enabled HIPAA for chat but has not applied a HIPAA configuration to Claude Code and Cowork. The unified HIPAA configuration is an organization-wide setting. Only the Primary Owner can apply it, it cannot be reversed, and the settings it turns off are not restored automatically. Owners can help with the preparation.

1. Check the Apply button. When it is grayed out with a message to contact Anthropic Support, the organization cannot apply the configuration by itself.
2. Write down which settings are currently on, along with each connector's tool permissions.
3. In GitHub, remove any required Claude Code Review check. Pull requests that depend on it cannot merge otherwise.
4. Decide what will replace MCP tunnels.
5. Name the person who will re-enable inference hooks immediately. Hooks turn off during the move, and requests go uninspected until they are back. An Owner opens Organization settings, goes to Data and privacy > Inference hooks, turns on hooks, and then turns on Enforce verdicts.
6. Have members save their work from Cowork in the cloud, which they cannot open after the change.
7. Have members back up local work. Their computers can permanently delete Code tab sessions, Cowork (local mode) tasks, and Claude Code transcripts and prompt history that have sat idle for 30 days, or for the cleanup period the organization set. Deletion can begin within minutes of the next time the app opens.
8. Ask IT to update Claude Code and Claude Desktop and prepare members' computers, because older versions stop working.